**Reading a Claude Managed Agents session over SSE in Python**

A Claude Managed Agents session reports its activity as a sequence of events. The Anthropic Python SDK delivers them over server-sent events (SSE) through `client.beta.sessions.events.stream(session_id=session.id)`, in the SDK's `beta` namespace. The call is used as a context manager, and the object it yields is iterated. Every event has a `type`, and the client branches on it.

```python
with client.beta.sessions.events.stream(session_id=session.id) as stream:
    for event in stream:
        if event.type == "agent.message":
            for block in event.content:
                if block.type == "text":
                    print(block.text, end="", flush=True)
        elif event.type == "session.status_idle":
            if event.stop_reason.type != "requires_action":
                break
        elif event.type == "session.status_terminated":
            break
```

What the agent says arrives in `agent.message` events. Such an event holds a list of blocks in `event.content`, so the code walks that list, keeps the blocks whose `type` is `"text"`, and reads `block.text` from each.

Two status events govern when the loop stops. `session.status_terminated` always ends it. `session.status_idle` needs a second look at `event.stop_reason.type`: the value `requires_action` says that the session is waiting on the client, and the loop has to go on streaming. Any other stop reason is grounds to break. The loop above leaves out the branches that answer the session in that waiting state, which a complete client adds.

The `for` statement can also finish without either `break` running. A stream may fail, and it may close with no error while the turn is still in progress. A client therefore treats only the turn-ending status as proof that the turn is over, and it opens the stream again until it has read that status.